The Shop plugin for Claude covers buying as well as product search. Its Claude marketplace listing says that a user who is ready to buy can check out instantly with Shop.app. The same listing also makes a claim about where the money goes, in these words: "Each purchase directly supports brands you love."